What do a group's members get after their group's setting on an organization-owned plugin is removed? Two outcomes are possible in the Claude Enterprise Plugins API: the organization-wide value applies to them, or a setting held by another of their groups does. An administrator should therefore not assume that everyone in the group lands on the organization-wide value. The request that triggers this fallback is `DELETE /v1/organizations/plugins/{plugin_id}/installation_settings/{target}` with the group's `rbac_group_` ID as `{target}`.